**Signing in through Okta and ending up on a free personal Claude account**

Someone in an Enterprise plan or Console organization with SCIM provisioning may pass Okta single sign-on and then find themselves in a free personal Claude account, outside the organization and away from their provisioned seat. This happens when the login email matches no provisioned account and organization creation is left unrestricted. If organization creation had been restricted, as recommended, the login would have stopped at "Account creation is blocked." Both outcomes can point to the same cause, an Okta SSO/SCIM email mismatch.